**Q: I'm new to this. Claude got a 403 through one of our Claude Tag federated cloud connections and it looks like a missing permission. Who do I grant it to, and does Claude have to sign in again afterward?**

Grant the IAM permission to whatever Claude acts as in that cloud. On AWS, that's the role you connected through federated agent access. On Google Cloud, it's the service account, or the federated identity itself when the connection names no service account.

Then ask Claude to try the request again. For AWS, the new permission applies without a new sign-in. If the role or identity already had the permission, look at revoked AWS sessions, another AWS policy that denies the action, or requests arriving with no token.